Lena, a computer science student, is building a workshop tool that splits attendees into small groups. Facing dozens of interfaces in the Zoom Windows Meeting SDK, she cannot tell where to begin.

The singleton hierarchy guide in the partner-built Zoom plugin (in Anthropic's knowledge-work-plugins repository) tells her to treat the hierarchy as a navigation map: "Start at a service, drill down to the feature you need, then call methods." Deeper levels give more specialized operations. Level 1 services handle lifecycle, Level 2 controllers group features, Level 3 helpers give role-based access, and Level 4 handles batch work.

Breakout rooms show the pattern, with `meetingService` as the `IMeetingService` pointer:

```cpp
IMeetingBOController* boCtrl = meetingService->GetMeetingBOController();
IBOCreator* creator = boCtrl->GetBOCreatorHelper();
if (creator) {
    creator->CreateBreakoutRoom(L"Room 1");
}
```

Only hosts get a valid creator. For many rooms at once, Lena goes one level deeper with `GetBatchCreateBOHelper()`.